A support manager notices two frustrations on his team. New hires cannot locate troubleshooting steps without asking a veteran, and one engineer runs an AI helper on a laptop whose output nobody else sees. Anthropic's case study on Notion describes both as the challenges Notion faced. The first was findability: Notion users generate meeting notes, project docs, process guides and product specs, and before Claude, getting an answer meant searching pages manually or waiting for a colleague who knew where to look. The second emerged as AI agents became able to produce real work. Most agent interactions are one-to-one, meaning one person working with one agent on one machine. That arrangement gives no visibility into what agents produce, has no approval workflows, and leaves colleagues no way to step in and iterate together.